The support bot for a meal-kit subscription has a prompt containing every menu, delivery window and pricing tier. Its developer has described the company thoroughly but has never shown the bot what a good reply looks like, and she wonders what to write next.

For customer support prompts on Claude, Anthropic recommends sample conversations as the step after static content, the fixed company and product information. The suggested amount is at least 4–5 "good" interactions, and their job is to guide Claude's responses. The range is a minimum, so one token example falls short of the recommendation. Anthropic's own Acme Insurance walkthrough includes five, stored together in a Python string named `EXAMPLES`.

The meal-kit developer could write one exchange each about delivery days, vegetarian options, plan sizes, support hours and an item the company doesn't sell. She then adds that string to the prompt after the menu and pricing blocks.